A proxy that limits downloads from `downloads.claude.ai` is the thing to look for when a Claude Desktop SSH remote session repeatedly shows `Try again in a few minutes`, the message for `[DOWNLOAD_BUSY]`. The device's own connection is what needs inspecting in two other cases. One is `Couldn't prepare the deploy locally` paired with a network code like `[ETIMEDOUT]`. The other is `Check your internet connection or ask your IT team to allow <address>`, which is `[DOWNLOAD_FAILED]`.